# Role review: "Workspace operations" on a Claude Enterprise plan

A team lead proposed this custom role. Its admin permissions would apply to group members whose role is set to "Custom."

| Area | Proposed level | Stated goal |
|---|---|---|
| Libraries | Can view | Approve plugin publish requests |
| User Management | Can manage | Offboard members, enable the new projects |
| Identity & Access | No access | Check the default model |

**Comment 1: Libraries is too low.** View opens both the Plugins & skills page and the Connectors page, but Plugins & skills is read-only at that level. There's no Add menu, no availability settings, and no way to approve or deny publish requests. Raise it to Manage. The separate Directory page requires Directory management (Manage), which Libraries Manage also includes.

**Comment 2: User Management is right for offboarding, with a limit.** The Members page needs this permission, and View would block adding, editing, and removing. Manage still can't remove an Owner or change an Owner's role; only Owners, Primary Owners, and members with Owner access (beta) can. It also can't grant or revoke the built-in Owner, Admin, or Primary Owner roles. Among admin permissions, Owner access alone can grant or revoke Owner and Admin.

**Comment 3: the projects goal isn't met.** A custom role that can manage members sees the Projects page read-only, as Admins do. Turning the new version of projects on or off, and picking the roles that can use it, requires Owner access (Manage).

**Comment 4: add Identity & Access at Can view.** The default model and model access are on the Models page, which this permission unlocks along with Groups and Roles. View is enough for checking and avoids Manage, which lets members expand their own access.